The `documentation` skill of Anthropic's Engineering plugin outlines an architecture doc in four parts. It opens with context and goals and continues with a high-level design that includes diagrams. Key decisions and trade-offs form the third part, and the fourth covers data flow and integration points.